Nadia inherited a Claude Desktop rollout at a marketing agency, along with a to-do list: change which models staff can pick, correct the rates behind cost estimates, restrict working folders, and add house instructions.

Two pages of the Enterprise Admin Console, Anthropic's hosted console for Claude Desktop 3P, handle this. Both are under **Organization settings > Desktop 3P**.

**Connection** holds the inference provider, authentication, request headers, models, cost-estimate rates, and **Desktop sign-in**. Her first two items go there.

**Capabilities** holds Unified Claude and Code, allowed folders and hosts, permission modes, tool policy, the built-in browser, users' own skills and plugins, skill scanning, Design and Slides, organization instructions, and **Claude.ai data import**. Folders and instructions go there.

Capabilities can be saved only after a connection is saved, and a setting works only on Claude Desktop releases that support it.